While writing test cases, a QA analyst tries the same endpoint twice, once with a slash at the end and once without. Other services she has tested bounce one form to the other, and she is unsure what to expect here.

She is testing a deployment of the Claude Tag Custom Gateway sample, from the GitHub repository anthropics/claude-tag-wif-gateway-sample. In this sample the discovery route `/list-services` and the proxy route `/services/{name}` answer directly, with or without a trailing slash. The gateway sends no redirect for a slash.

The reason is addressing. A redirect would name the address that the gateway sees, and that address can differ from the one the agent called. Her tests should therefore expect a direct answer in both forms.